Anyone looking for a Medicaid claims benchmark while working with Anthropic's healthcare fraud-detection skill will find that it cannot be downloaded openly. The skill's REFERENCE-DATA.md says that quality metrics are publicly available through DQ Atlas, but it marks the benchmark itself as "DUA-gated via ResDAC" and not public. The dataset under that restriction is T-MSIS TAF.